`name`, `access_type`, and `external_user_details` can each be changed with `POST /v1/user_profiles/{id}`, the Claude Platform call for updating a user profile after a change in the end customer's details or account status, such as a rebrand or a suspension. Only the fields you send change. `name` and `access_type` replace what is stored. Inside `external_user_details`, every field you send replaces its stored value, but clearing one isn't possible: the API answers `null` with a `400`.